A platform engineer added the company's brand plugin to the managed configuration of Claude Desktop on 3P (third-party mode), yet nobody is offered it when making slides. His Git marketplace entry uses a branch name as its `ref`.

A plugin listed in `artifactsDesignSystemPlugins` (the key, since version 5.11492.0, that names plugins usable as design systems in Design and Slides) is offered only when its marketplace is added to Plugin marketplaces and pinned there. For a Git marketplace, pinning means that `ref` is a full commit SHA, so he replaces the branch name with one.

A `url` marketplace is pinned differently: it needs `manifestSha256`, and the archive's `sha256` in its `marketplace.json`, unless the origin of the organization's gateway or bootstrap server serves the marketplace. He should also check where the plugin lives, because a plugin kept in another repository is never offered.